**Help-desk thread (illustrative): three questions about one Claude Managed Agents session**

**Developer:** My session has been running since this morning, and I want to cap its cost now. How do I add a budget?

**Support:** That isn't possible for a session created without `budget`. The field has to be in the `client.beta.sessions.create()` request. Once a session starts with a budget, you can change or remove it, so include one whenever a cap might be wanted. For this work you would need a new session.

**Developer:** Fine. For a $5 limit, is `amount` "5"?

**Support:** No, it is "500". The object looks like `{type: "limit", max_list_cost: {amount, currency}}`, it is a hard dollar cap on the session's spend, and `amount` is in cents. A value of "5" would mean five cents.

**Developer:** My update that set `vault_ids` was also rejected.

**Support:** That is expected, because `vault_ids` is accepted only at creation. Put your `vlt_*` IDs in the new create request. The vaults then supply two kinds of secret: auto-refreshing MCP credentials, and `environment_variable` secrets substituted at egress.

**Developer:** Last one. I opened `https://platform.claude.com/workspaces/default/agents/sessions/` plus my session ID and got "Session not found".

**Support:** Your API key probably belongs to a workspace other than the organization's Default one. The pattern is `https://platform.claude.com/workspaces/{workspace}/agents/sessions/{session.id}`, and `default` fits only Default-workspace keys. Substitute your workspace's ID. The session response won't give it to you, so read it from the Console URL bar or store it as a config value. With the right link you can follow the session live during development without parsing the event stream.